**Q: I backgrounded a `tau2 run` and I've been tailing things for a few minutes. The log is silent and `results.json` just shows an empty list. How do I track progress?**

Neither of those shows progress. `tau2`, the command-line tool of tau2-bench, buffers stdout. It also creates `results.json` up front with `"simulations": []` and fills it in only once the run finishes. A quiet log and an empty list are therefore normal during a run.

For a background run, the τ-bench setup guide in Anthropic's "Picking the Right Model" workshop says to wait for the process to exit, for example with this loop:

```bash
until ! pgrep -f "tau2 run" > /dev/null; do sleep 3; done
```

When the loop returns, read the output file and `results.json`.